Mid-conversation system messages, written `{"role": "system", ...}` inside `messages`, are the preferred way to inject dynamic context late in a cached Claude API conversation. A message added at turn 5 invalidates nothing before turn 5. They need no beta header and work, depending on platform, on Claude Opus 4.8, 5, 5.5 and 5.6, Claude Fable 5, 5.1 and 5.2, Claude Mythos 5, 5.1 and 5.2, Claude Sonnet 5.5 and 5.6, and Claude Haiku 5.5. Claude Sonnet 5 lacks them. Where they are unsupported, text in a user message carries the context.

```json
"messages": [
  ...history,
  {"role": "user", "content": "..."},
  {"role": "system", "content": "The order status changed to shipped."}
]
```